**How to lay out the model, effort and thinking sweep for a Claude API workload**

These steps belong to a measured latency search, in which candidate setups for a Claude workload are timed and scored on an eval against the baseline (today's setup).

1. **Decide caching before anything else.** Take one representative request shape and time it cold against cached, several times over. If caching is kept, it becomes part of the baseline. It must still face the eval: when this search is what switched caching on, include one uncached baseline in the first pass.

2. **Treat model, effort and thinking as a single space.** Tuning them one at a time misleads, since a larger model at lower effort may be both faster and better than a smaller model at higher effort, and the opposite can happen too.

3. **List the configurations.** Cross every current-generation Claude model the account can call with each effort level that model accepts and each thinking setting it accepts (on, off, up-front thinking off). Look above the current model as well as below it. Add older models only if the project runs one now or someone asks for them. Leave all other levers at baseline settings.

4. **Add an axis for subagents, if the task runs them.** Search their model and effort the same way. The cost limit per task covers the whole configuration.

5. **Consider fast mode.** This paid lever becomes a fourth axis when the cost limit has room for it, when the user asked what it buys, or when savings such as a smaller model could hold total cost per task inside the limit. In other cases, record it as "not tried: above your cost limit", with its price.